**Telling apart three ways a file can be too big**

A 600 MB archive fails on its own, because each file in the Files API is capped at 500 MB; the response is a 413, File too large. A modest file can fail when the organization already holds 1 TB, which yields a 400 called Storage limit exceeded. And a 500 MB plain text file that stayed within the cap can still be too large for the context window when it is referenced in `/v1/messages`. That rejection is also a 400, named Exceeds context window size.